**What to have ready before setting up MCP Tunnels**

*I'm new to this and was asked to hook Claude up to our internal MCP servers using MCP Tunnels. What should I line up before I start?*

MCP Tunnels, which is in private beta, has four prerequisites:

1. **A deployment target.** Use a Kubernetes cluster if you deploy with Helm, or a VM with Docker and Docker Compose.
2. **An Anthropic API token for the Tunnels API.** Generate it at claude.ai → Organization Settings → Connectors → Tunnels API, and revoke it once setup is finished.
3. **Outbound network access.** No inbound ports are required.
4. **One or more MCP servers** running in your private network, reachable by the MCP Gateway, the Anthropic-provided component that routes requests to them.